**Q: Drawing an architecture diagram for tomorrow's review. When Claude uses tools on a remote MCP server, does the arrow to that server start at my app or at Anthropic?**

With the MCP connector, it starts at Anthropic. The MCP connector is a beta feature of the Messages API in which Anthropic makes the connection to the remote MCP server on the server side, and Claude calls the tools hosted there directly. Your application's arrow goes to the Messages API.

To turn it on, send the beta flag `mcp-client-2025-11-20` through the beta namespace, `client.beta.messages.create(...)`. The same request describes the server in `mcp_servers` and references it with an `mcp_toolset` entry in `tools`. Label the feature as beta in your diagram, and check its availability on the platform where you run Claude.